**Q: After a redeploy my in-memory variables are gone. Where does the Claude Managed Agents reference loop for custom tools get its picture of pending calls? Python.**

It gets that picture from the session itself. The reference custom tool loop, the `async` client pattern for the beta sessions API, keeps each tool call's state from the session's own events. It records the tool-use events it reads and notes which processed events it has already seen:

```python
if event.id in seen:
    return
if event.processed_at:
    seen.add(event.id)
```

Because the state is derived from events, and the loop reads the session history when it starts, it can reconnect after a dropped stream or restart after the process stops. One consequence needs planning: a tool that was running when the process died runs again, so make your tools safe to repeat.